**Q: We're a commercial plan. A colleague says the coverage policies that the anthropics/healthcare prior-auth skill finds come from Medicare, so ours could be different. True?**

Your colleague is right, and the Prior Authorization Review Skill is written to say so during a review. After its coverage policy search through the CMS Coverage MCP Connector, the skill tells Claude to display this limitation notice:

> "Note: Coverage policies are sourced from Medicare LCDs/NCDs. If this review is for a commercial or Medicare Advantage plan, payer-specific policies may differ."

The caution covers Medicare Advantage plans as well as commercial ones such as yours.